# Worked Example: Matching Tools to a Suspected Misuse of Claude

A security analyst at a company on Claude Enterprise suspects that a Claude credential is being misused. The Primary Owner has already enabled the Claude Compliance API, which lets outside security platforms monitor Claude activity. The analyst writes down four questions and notes which integrations address each. The vendors are separate products, and a company would use whichever ones it has connected.

**1. Is the alert real?**
An API alert says little by itself. Sysdig detects suspicious Claude credential activity and lines it up with runtime and security events on that same machine, which turns the isolated alert into evidence of misuse.

**2. Whose key or agent is involved?**
Keys and agents are non-human identities (NHI). Token Security discovers, governs, and secures these identities, and it reports stale keys, gaps in ownership, and agent activity. Venice links AI agents to their owners' identities among the Claude Enterprise users that it discovers. It scores each one's blast radius and marks standing privilege for conversion to just-in-time access.

**3. What happened during use?**
Varonis lets a team investigate misuse across full sessions, in addition to monitoring usage and assessing AI-related risk with data context. Tenable draws on Claude Enterprise user interactions to detect malicious and suspicious activity. Straiker watches Claude chat and Claude Code in real time for prompt injection, data exfiltration, and agentic misuse, and it combines visibility, enforcement, and forensic investigation in a single platform.

**4. What should policy cover afterward?**
Vero Security provides security insights and context for governance and policy enforcement.